**Q: Our company is on zero data retention with the Claude API. Can just one team keep data for 30 days, or is it all or nothing?**

It isn't all or nothing. A Claude Console organization that uses zero data retention (ZDR) can turn on 30-day data retention for an individual Workspace, as long as it isn't the default Workspace. That Workspace moves to standard retention while the rest of the organization stays on ZDR.

The setting exists only for organizations on the Claude API that use zero data retention. If an organization already retains data for 30 days, the option won't appear in its Console at all. The change must be made by an Admin, Owner, or Primary Owner, on the **Data retention** page at platform.claude.com/settings/privacy.